**Q: How do I work out whether my MCP search tool has another page, and where it begins?**

Add the number of items you are returning to the current offset, then compare that sum with the total. The pagination example in the mcp-builder skill's SDK v2 guide, found in the anthropics/skills repository, does it in two lines:

```typescript
const nextOffset = offset + users.length;
const hasMore = data.total > nextOffset;
```

Here `users` is the list of items on this page and `data.total` is the overall count. The example then spreads the field into the page object conditionally, so `next_offset` appears only when `hasMore` is true:

```typescript
...(hasMore ? { next_offset: nextOffset } : {})
```

The sum uses `users.length`, the count actually returned, rather than `limit`.